**The Public web pages (web fetch) and Package managers buttons**

**Public web pages (web fetch)** and **Package managers** are buttons in the in-app configuration window of Claude Desktop on third-party (3P), found under **Capabilities** > **Allowed egress hosts**. Each adds its object entry, supported in Claude Desktop 20.3155.0 or later, to the `allowedEgressHosts` egress allowlist. The Enterprise Admin Console offers the same two buttons on its **Capabilities** page, though not in a permission policy. If the list already held a host or was set to empty, both add `none.invalid`, an entry matching no website, when only objects are left.